An IT administrator at a logistics firm wants Haiku models off for staff in Claude Desktop on 3P (third-party). Her plan is to prune the model list by hand and check it after every edit, in case a colleague adds one back.

The managed-configuration key `deniedModels` ("Disabled models") does this directly. It is a string array, available since version 20.10192.0. Any model it names is off, even if `inferenceModels`, the list of models shown in the picker, includes it. All other models stay available, including new ones.

```json
{"deniedModels": ["haiku"]}
```

She can set the key in an MDM profile or the local configuration file, or return it from a bootstrap server. Three places are not covered: the Microsoft 365 add-in, Claude Code in a terminal, and sub-agents where an SSH host starts Claude Code through its own launcher.